Federation issuers (`fdis_...`) and federation rules (`fdrl_...`) are resources that the Claude Admin API handles for Workload Identity Federation in a Claude Console organization. A federation issuer is a registered OIDC identity provider whose tokens may assert workload identity for the organization. A federation rule maps tokens from an issuer to service accounts, which are non-human identities, and to scopes. The Admin API registers issuers and manages rules, and both sets of endpoints accept only an access token with the `org:admin` scope.